**The `skills` parameter of `ClaudeAgentOptions`**

`skills` is a top-level parameter that version 0.1.62 of the Claude Agent SDK for Python added to `ClaudeAgentOptions`. It enabled skills on the main session with no manual configuration of `allowed_tools` and `setting_sources`. Three forms were accepted: `"all"` for every discovered skill, a list of named skills, or `[]` to suppress all skills.

```python
ClaudeAgentOptions(skills="all")  # every discovered skill
ClaudeAgentOptions(skills=[])     # suppress all skills
```

Version 0.2.129 later made names containing wildcards, as in `skills=["*"]`, raise `ValueError` at connect time, and advised `skills="all"` or a `Skill(...)` rule in `allowed_tools` as the replacement.